**Glossary: Git-related settings in self-hosted Claude Managed Agents**

The `git` keys below go in the settings file of a self-hosted Claude Managed Agents server and take effect once the change is applied. The last entry describes a proxy setting that Git traffic ignores.

**`git.allowed_hostnames`** lists the Git hosts that sessions may use. If a host's name resolves to a private address and another party controls its DNS records, put the host's IP address here instead of the name, and write repository URLs with that IP address too.

**`git.allowed_push_refs`** lists the branches that agents may push to. An entry ending in `/`, such as `refs/heads/agent/`, includes every branch under it. Omitting the key while the host stays listed gives agents read-only access. Permission to push includes permission to force push, which can erase a branch's history. The Git host alone can stop a force push, so important branches need protection there.

**`git.private_hostnames`** is for an allowed hostname that resolves to a private address when you control its DNS records. Write the name without a port. This entry supplements the one in `git.allowed_hostnames`, so the host appears in both places.

**`git.repository_skills`**, when set to `false`, stops the server from pointing agents to the skills in a repository's `.claude/skills` directory. The files remain readable by agents. Since anyone able to commit can instruct the agent through those skills, review commit access before attaching a repository, whatever this value is.

**`HTTPS_PROXY`** has no effect on Git traffic. The server opens its own direct connection to the Git host, and your network has to allow it.